Two hundred changed lines arrived for an off-by-one error in a karaoke app's song queue. Claude Opus 4.6 fixed the index, then tidied neighboring functions and annotated types across the file.

Claude Opus 4.5 and Claude Opus 4.6 tend to overengineer, and Anthropic's sample prompt for minimizing this has two rules that keep edits inside the request:

```text
- Scope: Don't add features, refactor code, or make "improvements" beyond what was
asked. A bug fix doesn't need surrounding code cleaned up. A simple feature doesn't need
extra configurability.

- Documentation: Don't add docstrings, comments, or type annotations to code you didn't
change. Only add comments where the logic isn't self-evident.
```

The karaoke developer adds both to the agent's prompt. The scope rule covers the tidying of nearby functions, and the documentation rule covers the annotations on untouched code. A comment remains welcome if the corrected index logic is hard to follow.